A dashboard, a data visualization, a detailed analysis tool, or a document editor can outgrow the compact cards and carousels that an MCP App shows inline in a Claude chat. When a task is rich enough to need extra space, or the content rewards undivided attention, the display mode to choose is full screen. It provides the immersive interface that complex interactions call for in MCP Apps, the interactive interfaces developers build for Claude conversations.